**Q: Our network blocks `source.zoom.us`, so the Zoom Video SDK script never arrives. Can we serve the file ourselves?**

The partner-built Zoom plugin's web troubleshooting guide (anthropics/knowledge-work-plugins) suggests this as a fallback, with two conditions: mirroring or self-hosting must be permitted, and you must be able to keep the copy's version in sync with the SDK you target. Its example downloads version 2.3.12 with curl:

```bash
curl "https://source.zoom.us/videosdk/zoom-video-2.3.12.min.js" -o public/js/zoom-video-sdk.min.js
```

The page then loads the local copy with a script tag:

```html
<script src="js/zoom-video-sdk.min.js"></script>
```

This is one of the guide's two remedies for the errors "ZoomVideo is not defined" and "WebVideoSDK is not defined", which appear when the SDK global is unavailable.